Choosing presents is only part of the job, since the items still have to be purchased, a pickup may need booking, and other people may need to be coordinated with. Once a shopper has settled on gifts with Claude's help, such as stocking stuffers for a spouse, children and parents, the product to use for those buying, pickup and coordination steps is Claude in Chrome.